**Which models can hand their reasoning to Claude Sonnet 5.6?**

A router that starts a conversation on Claude Haiku 5.5 and then escalates it to Claude Sonnet 5.6 keeps the reasoning from the first turns. One that starts on Claude Opus 5.6 does not. The cutoff is version 5.5: only Haiku, Sonnet and Opus models at 5.5 or earlier produce thinking blocks (stored reasoning) that survive the move in the Messages API. This is the carryover rule for model switches where Claude Sonnet 5.6 is the target.